To confirm that a change touches only the intended agent, it helps to view the Claude API resources that stay as they are, along with complete field values. The `ant` CLI shows both in an `ant apply` plan when you ask for verbose output, using `--verbose` or the short `-v`. Combined with `--dry-run`, which prints the plan and applies nothing, it gives a detailed preview:

```bash
ant apply --dry-run --verbose .
```